**The last message in my tutoring app is new every turn. How can a Claude cache marker on it ever produce a hit?**

The hit comes from the previous turn's entry. In a conversation that only grows, earlier blocks never change, so Claude prompt caching walks backward from the new `cache_control` breakpoint and finds what the last request wrote. Suppose turn 1 has 10 blocks with the breakpoint on block 10, which writes an entry there. Turn 2 has 15 blocks with the breakpoint on block 15. Nothing exists at 15 yet, so the lookback reaches block 10 and hits. Only blocks 11 through 15 are processed fresh, and a new entry is written at block 15. This holds as long as each turn adds fewer than 20 blocks.